Three things stay on the server when the Claude Messages API holds a conversation for later turns: the messages, the system prompt and the tool definitions. None of them reaches durable storage. The API holds them in memory, encrypted with a key that the server manages, and erases them within 1 hour of the last use, regardless of the expiry it assigned. The beta feature that works this way is message threads, and it is classed as not eligible for zero data retention (ZDR) despite these limits.